**I added our git server as a domain entry in the Claude Tag bundle, and I figured read-only was plenty since cloning only reads. Why would `git clone` still not be allowed through the self-hosted Agent Proxy?**

Cloning needs the `POST` method, and a newly created domain entry stays **Read-only** until you edit its methods. Change the entry so that it permits `POST`, and add nothing beyond the methods your sessions need.

This applies to Claude Code runners behind the self-hosted Agent Proxy (public beta) that don't use Anthropic-managed git. For those runners, the Claude Tag bundle that applies to their sessions must allow every git host they clone from over HTTPS.